`anthropic-java-bedrock` is the Java artifact for Claude in Amazon Bedrock (the `bedrock-mantle` endpoint). Add it together with `anthropic-java`, both at version 3.27.0, through Gradle or Maven:

```kotlin
implementation("com.anthropic:anthropic-java:3.27.0")
implementation("com.anthropic:anthropic-java-bedrock:3.27.0")
```

PHP, Ruby, and Rust also take two dependencies each. PHP and Ruby pair the Anthropic SDK with an AWS library, while Rust enables the `bedrock` feature and adds `tokio`:

```bash
# PHP
composer require anthropic-ai/sdk aws/aws-sdk-php
# Ruby
bundle add anthropic
bundle add aws-sdk-core
# Rust
cargo add anthropic --features bedrock
cargo add tokio --features macros,rt-multi-thread
```